A session thread in Claude Managed Agents (beta) is the workspace of one agent inside a multiagent session, meaning a session where several agents take part. Every agent gets its own thread to work in. Workflow runs also create session threads. When you want to examine what one particular agent did, its session thread is the place to look.